Priya has just joined a logistics firm that buys Claude through Google Cloud. She installed Claude Code, but she has no Anthropic API key and can't see how to make the tool use the company's cloud account.

She needs Claude Code's login wizard for Claude Models on Google Cloud (Google managed), the service in which Google operates Claude as part of Agent Platform. With the project prepared and her own access in place, she starts the app:

```bash
claude
```

At the login prompt she selects **3rd-party platform**, then **Google Vertex AI**. No entry is called Agent Platform, because the prompt still uses the former name, Vertex AI. A colleague who is already signed in to Claude Code doesn't see the prompt at startup. He runs `/login` inside Claude Code, which opens the same menu.